# FAQ: ending or extending an eval hill-climb

These questions concern the `/claude-api hillclimb` workflow, which improves a Claude-powered app by repeating one cycle against a fixed eval: run it, read the failures, change the code, run it again. Each round produces a variant of the app, and a rep is one repeated run of an eval case.

**The budget is almost spent, but the last round helped. Must the loop end?**
No. The budget guides the loop without forcing a halt. If the score is still rising, or an obvious idea remains untried, the agent running the loop says so and offers the user an extension.

**Scores have crept upward for several rounds. Is that progress?**
Only if the movement clears noise. Point estimates that drift while their intervals still overlap, round after round, most likely indicate a plateau. Before another content round, the remaining failures should be sorted by root cause.

**How can a wide interval be narrowed?**
Add reps to that variant's `results.jsonl`, add reps to the baseline's file as well so the comparison stays fair, and rebuild the report. The report works from whatever rows exist, so a fresh round directory is unnecessary.

**The original goal has flattened out. What is left to try?**
Another target. Among the guardrail metrics and perf fields not yet pursued, pick the one with the most headroom, and aim a round at it on the condition that earlier gains don't regress. The user set the goal and may regard the work as done, so the switch is offered and agreed first.

**When does the loop actually stop?**
It stops once no metric shows obvious room to improve. The alternative is to report the best variant so far and ask the user.